**Q: I'm curious what happened once Apollo Research found holes in Claude Code's auto mode. What did Anthropic change?**

The engagement followed what Anthropic calls a standard find-fix-verify loop. Apollo Research, a UK-based AI safety startup, shared a set of attacks that had succeeded against auto mode, along with recommendations for strengthening it. Anthropic then hardened the classifier, the component that reviews each tool call in auto mode, primarily by giving it more context about the environment it protects. That context included repository visibility, git state, and data-handling rules about where secrets and sensitive information can be accessed and shared. In the verify step, Apollo re-tested the hardened classifier on a separate set of attacks.